"Revenue grew 15% to $1.2B" is how a sentence in an earnings update should open, with the number first, whereas "Strong revenue" is the version to avoid. An unquantified phrase like "strong performance" counts as vague language. The report also abbreviates "versus" as "vs.", stays direct and concise, and spends its space on new developments rather than basic facts about the company. These rules make up the "Clarity & Directness" group in the writing style checklist of the earnings-analysis skill in anthropics/financial-services, Anthropic's GitHub repository.